**The thinking block came in response 1, the text in response 2. One turn or two?**

*With Resumable Messages, my first Claude API response finished a thinking block and then hit `max_tokens` in the text. I resumed once and got `end_turn`. How should I picture the result?*

Picture a single assistant turn produced by two requests. In the Resumable Messages beta, you build that turn from the complete blocks of each response. Here that means the thinking block from response 1 followed by the text block from response 2. The second response delivers the text block whole, containing both the output from before the pause and the new output. The `incomplete_text` item in the first response's `incomplete_content` is therefore not a piece that you add.